**Worked example: checking a statistic in a draft article with the Claude API**

An editor has a draft claiming that cycling trips in a city rose 18 percent over five years, and wants the number verified. The job has three stages, and Claude Platform has a tool for each.

*Stage 1: find sources.* The editor doesn't know where the data is published, so the work starts with the web search tool, which lets Claude search the web and cite what it finds. This Python SDK request enables it:

```python
client = anthropic.Anthropic()

response = client.messages.create(
    model="claude-opus-5-6",
    max_tokens=4096,
    messages=[
        {
            "role": "user",
            "content": "Find published annual cycling trip counts for Lisbon",
        }
    ],
    tools=[{"type": "web_search_20250305", "name": "web_search", "max_uses": 10}],
)
```

Web search is a server tool, meaning that the API runs it internally. The call appears in the response as a `server_tool_use` block, and the application sends no `tool_result` for it. If a long-running turn ends with the stop reason `pause_turn`, the application continues by sending the paused content back as an assistant message.

*Stage 2: read the report.* Suppose a cited result points to the transport authority's annual report. With an exact address in hand, the web fetch tool applies. It retrieves and reads the content at a specific URL, adding live web content to Claude's context.

*Stage 3: redo the arithmetic.* The code execution tool runs Python and Bash code in a sandboxed container. Claude can use it to analyze the yearly counts, compute the percentage change, revise the script if the first attempt mishandles a missing year, and generate a file containing the table.

The editor ends up with citations from the search, the report's content from the fetch, and a computed figure to compare with the 18 percent in the draft.